Ruby code that talks to Claude in Amazon Bedrock, meaning the Messages API on the `bedrock-mantle` endpoint, starts by loading the `anthropic` library and building a client for a region such as `us-east-1`. The request body has the same shape as on the Claude API, with an `anthropic.`-prefixed model ID. The client to instantiate is `Anthropic::BedrockMantleClient`. Below, it asks Claude Opus 5.5 a question and prints the first text block.

```ruby
require "anthropic"

client = Anthropic::BedrockMantleClient.new(aws_region: "us-east-1")

reply = client.messages.create(
  model: "anthropic.claude-opus-5-5",
  max_tokens: 1024,
  messages: [{role: "user", content: "What is a hash map?"}]
)

text_block = reply.content.grep(Anthropic::Models::TextBlock).first
puts text_block.text if text_block
```